**Token and tunnel checks when Rivet handlers receive nothing**

Missing webhook events in a Zoom Rivet app can be worth tracing beyond the endpoint URL. One question is whether the ngrok forward is still running and whether it points at the receiver port. Another is whether the secret token given to Rivet agrees with the one in the app configuration; the setting to compare is `webhooksSecretToken`. Both checks come from the "Webhooks never reach handlers" entry of "Rivet Common Issues", the troubleshooting guide in the Zoom plugin's `rivet-sdk` skill.